An engineering manager has one developer and a week to contribute several skills to a Claude plugin for Zoom. He is deciding which parts of the job could be handed to an AI assistant.

The contribution guide of the Zoom plugin (`partner-built/zoom-plugin/CONTRIBUTING.md` in anthropics/knowledge-work-plugins) lists five tasks that Claude can help with:

| Task | How Claude helps |
|---|---|
| Research | Search docs, forums, GitHub for information |
| Drafting | Create initial skill content following templates |
| Code examples | Generate working code snippets |
| Cross-referencing | Check consistency across skills |
| Formatting | Ensure markdown is correct |

The guide also names what requires human review: technical accuracy, real-world gotchas, business logic and security practices. It tells contributors to always cross-check AI-generated content with official sources. He assigns the five listed tasks to Claude-assisted work and reserves his developer's time for those reviews.